Olu is designing a confirmation screen for an events agency's admin panel. After someone switches a paused Claude agent back on, the screen should show its details, and he wants to know what the reply gives him to display.

The beta Claude API endpoint Unpause Deployment (`POST /v1/deployments/{deployment_id}/unpause`) answers with a `BetaManagedAgentsDeployment` object, describing a Managed Agents deployment, a configured instance of an agent. Anthropic's example response has these top-level fields:

- Identity: `id` (such as `depl_...`), `type`, `name`, `description`, `metadata`
- Setup: `agent`, `environment_id` (such as `env_...`), `vault_ids` (such as `vlt_...`), `resources`, `initial_events`, `async_tools`, `schedule`, `budget`
- State: `status`, `paused_reason`
- Timestamps: `created_at`, `updated_at`, `archived_at`

In that example `paused_reason` and `archived_at` are null, `resources` is an empty array and `metadata` an empty object, so Olu's screen handles empty values for those fields.